**Decision guide: which context window does your model get in Claude Code on Amazon Bedrock?**

Claude Code can reach Amazon Bedrock through the Invoke API or through Mantle, an endpoint that serves Claude models in the native Anthropic API shape. The model and the endpoint together determine what you need to do for a 1M token context window.

| Your setup | How you get the 1M window |
| :- | :- |
| Fable models | Default on the Invoke API and Mantle |
| Sonnet 5 and later | Default on the Invoke API and Mantle |
| Opus 4.7 and later | Default on the Invoke API and Mantle |
| Haiku 5.5 | Default on the Invoke API |
| Opus 4.6 or Sonnet 4.6 on the Invoke API | Select the `[1m]` variant |
| Application inference profile ARN | Map its model to the ARN with a `modelOverrides` entry |

**If you use a Fable model, Sonnet 5 or later, or Opus 4.7 or later,** do nothing, because no `[1m]` suffix is needed. For the Fable models and Opus 4.7 and later on the Invoke API, this default applies from Claude Code v2.1.287.

**If you use Opus 4.6 or Sonnet 4.6 on the Invoke API,** you have two routes. The Bedrock setup wizard, opened with `/setup-bedrock`, offers a 1M context option when it pins either model. When you pin the model by hand, append `[1m]` to the model ID.

**If you want a 200K window rather than the 1M default,** set this variable:

```bash
export CLAUDE_CODE_DISABLE_1M_CONTEXT=1
```